An event planner likes the idea of an assistant that drafts replies to venues, but she wants to know whether an email could go out before she has seen it. Claude Duet, Anthropic's app where Claude works as a proactive agent, divides the work this way: it reads, drafts, and prepares work on its own, and it is built to check with the user before important actions, like sending an email or making a purchase. The aim, in Anthropic's words, is that "Important decisions stay with you." There is a caveat the planner should keep in mind. Claude Duet won't always ask first, for example when it runs a task that the user has scheduled. If she schedules a task, she should not count on a confirmation before it acts.